At a craft brewery, a batch-tracking assistant pulls fermentation readings for forty tanks and floods its context with numbers. The developer plans to have Claude crunch them in a script, and wonders how long the intermediate files and outputs are kept.

The fitting feature is programmatic tool calling, in which Claude's code calls the developer's tools from inside a code execution container so that only the final output enters the context window. It needs the code execution tool, version `code_execution_20260120` or later, in a Messages API request to a supported model.

Retention follows from that design. The feature is built on code execution containers, so container data, including execution artifacts and outputs, is retained for up to 30 days. Programmatic tool calling is not eligible for zero data retention (ZDR).